Kenji, a system administrator, has just been handed an Anthropic API key and wants to confirm from a terminal that it works before anyone writes application code. He has curl and nothing else installed.

A direct call to the Claude Messages API does the job. The request goes to `https://api.anthropic.com/v1/messages` with three headers: `Content-Type: application/json`, `anthropic-version: 2026-10-21`, and `Authorization: Bearer $ANTHROPIC_API_KEY`, which carries the key from an environment variable. The API reference's example for the beta Create a Message endpoint also sets curl's `--max-time 600`.

```bash
curl https://api.anthropic.com/v1/messages \
    -H 'Content-Type: application/json' \
    -H 'anthropic-version: 2026-10-21' \
    -H "Authorization: Bearer $ANTHROPIC_API_KEY" \
    --max-time 600 \
    -d '{
          "max_tokens": 1024,
          "messages": [{"content": "Hello, world", "role": "user"}],
          "model": "claude-opus-5-5"
        }'
```

A successful call returns status 200 with a message whose `content` holds Claude's reply.